**Opening a whole tool inside Claude**

Interactive connectors link Claude to outside tools and show those tools inside the Claude interface. Anthropic's Claude changelog announced a change in how much of a tool an interactive connector can show. Instead of a small live view, the connector can now open the entire tool in Claude. It can sit beside the conversation, so that the chat and the tool are visible together, or it can fill the screen. This depends on the connector: the whole tool opens only where that connector supports it.

Once a tool is open, it is more than something to look at. A user who has a page, a row or a file open can ask Claude to change it, and the edit shows up in the tool while Claude is making it. These edits go through the usual permission step, since the user approves them exactly as they approve a connector's actions.

The technical foundation is MCP Apps, the extension on which interactive connectors run. The same changelog entry told developers that support for more of MCP Apps, including app tools and embedded sites, was in public preview.